A typo in a list of plugins meant to be frozen leaves the intended pin unprotected, so the mistake needs to be visible. Two cases raise a workflow `::warning`: a name that corresponds to no pinned marketplace entry, and a name that does not fit `[a-z0-9-]{2,64}`. The warning flags the problem but does not protect the pin. This check applies to the `freeze-shas` input of the `bump-plugin-shas` action in the anthropics/claude-plugins-community repository.